The Claude SDK tool runner (beta), which executes tools when Claude calls them, normally doesn't run the tool calls of a turn that stopped with `schema_enforcement_failed`. That stop reason marks output that didn't match its schema on models later than Claude 5.5. SDK age is one exception to this behavior: versions released before August 26, 2026, can run those calls, even an unfinished one. Use the latest version of your SDK.